The memory setting in claude.ai must be on for Claude to read and save project memory, the notes it keeps about a project in Claude Code Projects (public beta). If it's off, turn memory on in your claude.ai settings under Capabilities, restart Claude, and then start a new thread. On a Team or Enterprise plan where you can't turn it on yourself, ask an Owner to allow memory for your organization or for your role.